**If everyone gets the same Claude Code managed settings file, how can each person have a separate gateway key?**

*I'm new to this, and one shared file sounds like one shared key.*

The file can carry a command rather than a key. Set `apiKeyHelper` in the managed settings file to a command that Claude Code runs to fetch the LLM gateway credential:

```json
{
  "apiKeyHelper": "/usr/local/bin/get-gateway-key"
}
```

The command is identical everywhere, but it authenticates to your secrets store as the developer on that machine, so every machine ends up with its own key. There is a second option if you'd rather not use a helper: hand out the keys through the secrets process you already have, and let each developer set `ANTHROPIC_AUTH_TOKEN` on their own.